Customer-managed encryption keys (CMEK) allow one AWS KMS key to serve another workspace on Claude Platform on AWS later. When the key policy lists workspaces, follow this order:

1. Create the workspace without the key, if it doesn't exist yet. Creation is what gives it a compartment ID and an ARN.
2. Edit the key policy to include the workspace.
3. Attach the key in the Claude Console.

The compartment ID appears under **Encryption key** on the Data retention page, and the Get Workspace endpoint returns it as `compartment_id`.